**Porting note: moving an agent from Managed Agents to the Messages API**

An agent rebuilt on the Messages API loses a behavior that it had without any configuration in Managed Agents. There, compaction is always on, and the session's conversation history is compacted to fit the context window. A Messages API loop gets threshold compaction only by asking for it.

Compaction is worth carrying over for two reasons. Summarizing older context as the context window limit approaches extends the effective context length of a long-running task. It also keeps the active context small, and response quality degrades as a conversation grows.

To opt in, add the `compact_20260112` strategy to `context_management.edits`. Compaction then begins at 150,000 input tokens by default. The feature is in beta, so the request also needs its beta header. Here is the loop's core call in the Python SDK, on Claude Opus 5.6:

```python
client = anthropic.Anthropic()

def take_turn(messages):
    response = client.beta.messages.create(
        betas=["compact-2026-01-12"],
        model="claude-opus-5-6",
        max_tokens=16000,
        messages=messages,
        context_management={"edits": [{"type": "compact_20260112"}]},
    )
    messages.append({"role": "assistant", "content": response.content})
    return response
```

Two similar strings appear in that call, and they are easy to swap:

| Purpose | Exact value |
| --- | --- |
| Beta header | `compact-2026-01-12` |
| Edit type | `compact_20260112` |

The header has hyphens throughout, while the edit type has one underscore followed by an unbroken date. The append line passes `response.content` whole, so any `compaction` block, which holds the summary, stays in the message history.